**Pre-launch checklist: client settings for a C# service that calls the Claude API**

Before shipping a .NET service built on the Anthropic C# SDK (the `Anthropic` NuGet package, official as of version 10), confirm these four items on your `AnthropicClient`.

1. **Check `MaxTokens` against the timeout.** Non-streaming requests get 10 minutes by default, but only when `MaxTokens` is 20,000 or more. Below that value the default shrinks and can be as short as 30 seconds. If you need a fixed limit, assign a `TimeSpan` to `Timeout`.
2. **Decide how many retries you want.** An unconfigured client follows a retryable failure with at most two more tries, so a call makes three attempts at most. `MaxRetries` counts the retries, not the first try.
3. **Choose when type mismatches surface.** Turning on `ResponseValidation` makes the SDK verify upfront that responses are completely well-typed, which spares you from calling `Validate` on each response.
4. **Pick a scope for each setting.** `MaxRetries`, `Timeout`, `ResponseValidation` and `StreamIdleTimeout` (the no-data limit for a stream that has started) are all accepted in two places: on the client, or through `WithOptions`.

Client-wide values go in the object initializer:

```csharp
using System;
using Anthropic;

AnthropicClient client = new()
{
    MaxRetries = 3,
    Timeout = TimeSpan.FromSeconds(42),
    ResponseValidation = true,
};
```

A call with different needs gets its own values instead. Here `parameters` is a `MessageCreateParams` instance:

```csharp
var message = await client
    .WithOptions(options =>
        options with { MaxRetries = 3 }
    )
    .Messages.Create(parameters);
```

Put `Timeout = TimeSpan.FromSeconds(42)` or `ResponseValidation = true` inside the braces to override those settings the same way. The original `client` is unaffected by `WithOptions`.